**Code review: input handling in a Python browser use executor**

The Python helpers below belong to an executor, the application code that runs calls from Claude's browser use tool (`browser_toolset_20260801`, Messages API). The API states input bounds and output conventions to Claude without enforcing them, so this code must apply them.

```python
def check_navigate(inp):
    if not inp["url"].startswith("http"):
        raise ValueError("bad url")

def check_key(inp):
    if not 1 <= inp["repeat"] <= 10:
        raise ValueError("bad repeat")

def check_duration(inp):
    if not 1 <= inp["duration"] <= 60:
        raise ValueError("bad duration")

def cap_tree(tree):
    return tree[:50000]
```

**`check_navigate`.** It rejects `"back"`, `"forward"` and `"reload"`, which are valid history keywords, and it rejects scheme-less URLs that should load as `https://`. Use a URL parser instead of a prefix test, and answer any scheme other than `http` or `https` with an error result. On success, acknowledge briefly and add a `browser_state` block when the URL or title changed.

**`check_key`.** `repeat` is optional, defaults to 1 and runs up to 100. The handler must also interpret `text` as a single key (`"Enter"`), a chord (`"ctrl+a"`) or a space-separated sequence (`"Backspace Backspace"`). The `type` member needs no such parsing, because it enters its string literally at the current focus.

**`check_duration`.** The range is 0 to 30 seconds, both for `hold_key`, which holds a key or chord, and for `wait`, which pauses.

**`cap_tree`.** The 50,000-character cap for `read_page` is right, but silent truncation is not. State the cap in the text so Claude can retry with a smaller `depth` (default 15, minimum 1) or a `ref` to one subtree.

```python
def check_key(inp):
    if not 1 <= inp.get("repeat", 1) <= 100:
        raise ValueError("bad repeat")

def check_duration(inp):
    if not 0 <= inp["duration"] <= 30:
        raise ValueError("bad duration")
```